**Design note: who may cancel a work item in a webhook-triggered Managed Agents worker**

A webhook-triggered self-hosted worker for Claude Managed Agents (beta) processes queued work items in response to an HTTP delivery. The delivery can drop or time out while an item is still running. In this Python SDK design, that event leaves the item alone, and a shutdown routine does the canceling.

```python
import asyncio

inflight: set[asyncio.Task[None]] = set()


async def shutdown() -> None:
    for task in inflight:
        task.cancel()
    await asyncio.gather(*inflight, return_exceptions=True)
```

After verifying the event, the handler runs `run_queued_work()`, your coroutine that drains the queue and calls `handle_item()` on each item:

```python
    task = asyncio.create_task(run_queued_work())
    inflight.add(task)
    task.add_done_callback(inflight.discard)
    try:
        await asyncio.shield(task)
    except asyncio.CancelledError:
        return {"status": "shutting down"}, 503
    return {"status": "ok"}, 200
```

`asyncio.shield` keeps a lost delivery from canceling the task. Finished work yields 200 "ok", while `CancelledError` yields 503 "shutting down".

The `inflight` set gives `shutdown()` something to cancel. Canceling and then gathering lets each running item upload changed memory files and remove its store directories before the process exits.

Await `shutdown()` from the host's shutdown hook. Under uvicorn, that is the ASGI lifespan shutdown, which runs on SIGTERM; in FastAPI it is the lifespan code following `yield`. Because uvicorn lets open requests finish before running the hook, set `--timeout-graceful-shutdown` to cap the wait.